Before moving to a new `@zoom/rivet` release, it helps to know exactly which version is in use and which is the target, so both are pinned. Constructor options and endpoints that changed are found by comparing TypeDoc module pages, and the event names and payload fields that handlers depend on are validated. These are the first three items of the safe upgrade checklist in the rivet-sdk skill, part of the partner-built Zoom plugin in anthropics/knowledge-work-plugins.